An esports tournament platform launches many different agents at once when a season opens, each calling a bracket-management MCP server under its own identity. During the burst, some calls fail, and a minute later they work again.

These agents use workload authorization grants, a Claude Managed Agents feature in beta and available by request. A grant is a short-lived JSON Web Token that Anthropic signs and exchanges for an access token. Anthropic caps the number of grants it signs per organization per minute. Past that cap, any call needing a new token fails until the next minute begins.

Because each agent has its own token for each `wag` credential, many agents making first calls together need many tokens. Sessions of one agent using the same credential share a token. The developer retries a failed session by sending it another message after the minute rolls over.